**The `shopping_agent_runtime` loop for models before 5.5**

`shopping_agent_runtime`, the shopping agent's Messages API package in anthropics/commerce-agents, gives a model before 5.5 a different loop. The turn's context goes in as a second system block, grounding reads are forced, and the turn ends on its chips (`round_closes_turn` in `commerce_common/turn.py`). This loop also compacts a long `messages` list, the conversation that the host stores. When the `turn_complete` event has a nonzero `results_cleared`, the host stores the whole list again. The "Earlier models" part of `docs/deployment.md` compares the two loops.